**Design note: token file rotation for a Python service on self-managed Kubernetes**

The service calls the Claude API through Workload Identity Federation (WIF), in which the Anthropic Python SDK exchanges an identity token for a short-lived Anthropic access token. WIF supports self-managed and on-premise Kubernetes clusters through projected service-account tokens. Other supported sources include GitHub Actions OIDC tokens, Okta client-credentials applications, and SPIFFE JWT-SVIDs from SPIRE, another conformant issuer, or Idira Secure Workload Access.

The client takes no arguments, and the deployment injects the federation environment variables, including `ANTHROPIC_IDENTITY_TOKEN_FILE`:

```python
from anthropic import Anthropic

client = Anthropic()
```

**Picking up new tokens.** No reload logic is needed. Every exchange rereads the file, and Kubernetes rotates these tokens well ahead of `exp`.

**Rotation timing.** If the token carries a `jti` claim, it is single-use by default, and the file must change before each refresh. The first attempt is the advisory refresh, 120 seconds before the cached access token expires. If the endpoint is unreachable then, the SDK keeps using its cached token for the roughly 90 seconds it remains good. At 30 seconds before expiry the refresh is mandatory, and a failed exchange surfaces as an error. The rotation interval should therefore sit well inside the minted token's lifetime.

**Restarts.** A restarted process that presents an already exchanged token fails with `jti_reused`, just as a refresh against an unrotated file does.

**Fallback.** Turning off `check_jti` is held as a last resort for a source that cannot rotate often enough. It applies to the whole federation issuer, leaving all of its rules without replay protection.